Two origins exist for the spans, or individual trace records, that describe Messages API requests and Claude Managed Agents sessions: the Claude SDK is one, and the API itself is the other. A developer deciding where trace data will come from therefore has these two places to consider. Both belong to OpenTelemetry export, which Anthropic offers in beta.